The `main` function of the Kotlin client in the Model Context Protocol (MCP) "Build an MCP client" tutorial runs inside `runBlocking`. It first requires at least one command-line argument, the path to the MCP server. It then reads `ANTHROPIC_API_KEY` with `System.getenv` and requires a value that is neither null nor blank. After both checks it creates `MCPClient(apiKey)`, the tutorial's client class, and inside `client.use` connects to the server and starts the chat loop.

```kotlin
fun main(args: Array<String>) = runBlocking {
    require(args.isNotEmpty()) { "Usage: java -jar <path> <path_to_server_script>" }

    val apiKey = System.getenv("ANTHROPIC_API_KEY")
    require(!apiKey.isNullOrBlank()) { "ANTHROPIC_API_KEY environment variable is not set" }

    val client = MCPClient(apiKey)
    client.use {
        client.connectToServer(args.first())
        client.chatLoop()
    }
}
```